**Code review: pointing a Messages API client at Claude Fable 5**

A pull request changed the model ID in a chat service. This fragment of the JSON request body shows the fields under review:

```json
{
  "model": "claude-fable-5",
  "thinking": {"type": "enabled", "budget_tokens": 8000}
}
```

**Comment 1, blocking.** The `thinking` object sets a manual extended thinking budget. Claude Fable 5 and Claude Mythos 5 answer that with a 400 error, since adaptive thinking is their only thinking mode. Swapping in `{"type": "disabled"}` is no fix, because these models do not support it. Remove the budget.

**Comment 2, blocking.** The description says that the service prefills the start of the assistant's reply to steer its format. Assistant prefill returns a 400 error on Claude Fable 5 and Claude Mythos 5, so that step has to go.

**Comment 3.** The interface has a panel for Claude's reasoning. On Claude Fable 5, `thinking.display` defaults to `"omitted"`. Set `display: "summarized"` to receive readable thinking summaries, and label the panel as a summary, because the raw chain of thought is never returned.

**Comment 4, blocking.** The description also mentions shortening thinking blocks before the conversation history is sent back. In a multi-turn conversation on the same model, pass those blocks back unchanged.

**Comment 5.** Nothing in the change handles `stop_reason: "refusal"`. The Messages API returns that value when one of Claude Fable 5's safety classifiers declines a request. The classifiers check the request and also run during response generation, so the handler should cover a refusal with no output and one that arrives partway through.